**Narrowing spend limit increase requests to specific people**

To see only the spend limit increase requests submitted by particular users, give the Claude API their `user_...` tagged IDs, such as `user_01WxYzAbCdEfGhJkMnPqRsTu`. Because the filter takes an array of strings, it can name more than one requester, and it can also be left off entirely. On List Spend Limit Increase Requests (`GET /v1/organizations/spend_limit_increase_requests`), the query parameter that accepts these IDs is `actor_ids[]`.

```
GET /v1/organizations/spend_limit_increase_requests?actor_ids[]=user_01WxYzAbCdEfGhJkMnPqRsTu
```